Joining a Claude Code tool span to the `tool_decision` event, the `tool_result` event or the hook payload for the same call takes one shared key. That key is `tool_use_id`, found on both the `claude_code.tool` and `claude_code.tool.execution` spans of the beta OpenTelemetry traces. Its value comes from the model's `tool_use` block, except for calls from code in Code Mode, where Claude Code creates the ID itself. Queries written against OpenTelemetry GenAI semantic convention names can read the identical value from `gen_ai.tool.call.id` on either span.